A nonprofit's sole developer is starting a Python script that will sync grant codes onto the organization's claude.ai projects. Before writing anything else, she wants to print the reporting categories that an owner has set up in their Claude Enterprise organization, along with their IDs.

Those categories are tag keys, part of the beta project tags feature for Claude Enterprise. With an Enterprise Admin API key that has the `read:project_tags` scope stored in the `ANTHROPIC_API_KEY` environment variable, the latest Python SDK lists them like this:

```python
client = anthropic.Anthropic()

for tag_key in client.beta.organization.apps.project_tag_keys.list():
    print(f"{tag_key.key}: {tag_key.id}")
```

Each printed line pairs a name such as `cost_code` with an ID such as `tkey_011CApj74oBi3YEPAowfXi4W`. The request returns the organization's active tag keys, newest first. The SDK sends the `ce-project-tags-2026-10-09` beta value on her behalf.